Grace wrote "high adoption" as the goal for a new offline mode in her field-survey app. Her manager asked what number that meant, who would measure it and when, and she had no answer.

Guidance on setting targets appears in the write-spec skill of Anthropic's product-management plugin. The skill says success-metric targets should be specific: "50% adoption within 30 days", not "high adoption". They should be based on comparable features, industry benchmarks or explicit hypotheses. There should be both a "success" threshold and a "stretch" target. The spec should define the measurement method, meaning what tool, what query and what time window. It should also specify when the evaluation will happen: 1 week, 1 month or 1 quarter post-launch.

Grace can rewrite her goal with two numbers drawn from a comparable feature, a named query and an evaluation date.